**Why user registry policy can have no effect on Windows**

User-level policy that seems to do nothing for Claude Desktop on third-party (3P) on Windows may be overridden by machine policy. The app doesn't combine its two policy hives: with machine policy in place under `HKLM\SOFTWARE\Policies\Claude`, everything under `HKCU\SOFTWARE\Policies\Claude` is disregarded, including keys that the machine policy never sets. Besides these two managed registry locations, the app has a local configuration directory for the user at `%LOCALAPPDATA%\Claude-3p\configLibrary\`.